A developer adding file editing to a recipe-publishing tool has started hand-writing a long parameter description for reading and changing text files. She wonders how much of it Claude needs before it can fix a typo in a recipe.

The text editor tool on the Claude API uses a schema that Anthropic defines, so a Messages API request can provide it with just a type and a name. The type is `text_editor_20250728` and the name is `str_replace_based_edit_tool`. In the Python SDK with `claude-opus-5-6`:

```python
client = anthropic.Anthropic()

response = client.messages.create(
    model="claude-opus-5-6",
    max_tokens=1024,
    tools=[{"type": "text_editor_20250728", "name": "str_replace_based_edit_tool"}],
    messages=[
        {"role": "user", "content": "There's a typo in pancakes.txt. Can you fix it?"}
    ],
)
```

That single entry in `tools` makes the `view`, `str_replace`, `create` and `insert` commands available. Her remaining work is the code that carries out each command on her files.